**What am I supposed to do with the `item_id` values under `transcripts`?** First week on this, and a Safety Case just landed in our queue.

Each `item_id` points to one flagged message, and reading those messages is how you investigate the Safety Case. Send the ID to the Safety Cases API, which is in beta and belongs to the Compliance API. With the Python SDK:

```python
client = anthropic.Anthropic()

item = client.beta.compliance.review.items.retrieve("msg_01XFDUDYJgAACzvnptvVoYEL")

print(item.to_json())
```

The result is a `compliance_review_item`, which holds the message along with the sender that Anthropic recorded for it. Repeat the call for every entry in `transcripts`, and save the results right away because messages expire. On Claude Platform, this call uses an access token with the `flagged_messages:read` scope.